A backend engineer named Tomasz has one long script that reads user input, calls Claude and edits files, all tangled together. He would like to see those jobs separated cleanly.

The command-line chatbot project in the Claude Academy course "Claude with Google Cloud's Vertex AI" shows such a split using the open standard MCP. The Python project has two main components:

- **The MCP client** handles user interactions and communicates with Claude.
- **The MCP server** provides tools for reading and updating documents.

Mapped onto Tomasz's script, the input handling and the calls to Claude belong to the client, and the document reading and editing belong to the server. The course builds both components purely for educational purposes; real-world projects typically implement only one of the two.